**The JSON config export as a Linux managed file**

**JSON config** is an export option in the in-app configuration window of Claude Desktop on third-party (3P), reached by clicking **Export**. The file it produces can serve as the Linux managed configuration when saved, without edits, at `/etc/claude-desktop/managed-settings.json`. The one exception is the setup of `sshHostProgramsPreinstalled`, whose keys go at their nested places in the export. Earlier versions of Claude Desktop reject the exported file, so the device needs updating first.